**Documented fallback behavior for MCP extensions**

Fallback behavior describes what happens when a Model Context Protocol (MCP) peer lacks support for an extension, and documenting it in the extension is good practice. The right fallback differs by extension. A server that offers UI-enhanced tools should still return meaningful text content to clients without the UI extension. A server that requires a specific authentication extension, by contrast, can reject connections from clients that do not support it.